Twenty-eight days is the oldest a session can be and still get reviewed for risk in self-hosted Claude Managed Agents. A five-week-old session is therefore out of range. A recent session is also left out if its agent wasn't selected or if the session is very large. Cost has a ceiling too, which is $2,000 USD a day, counted at list prices. These are the coverage rules and limits of a risk detection check.